A hospital pharmacist supporting a blinded trial wants to know whom to call if an emergency requires finding out which treatment a patient received, or if a dose needs deciding.

Anthropic's clinical-trial-protocol skill, in the anthropics/life-sciences repository, assigns both to the medical monitor in its guidance for protocol Section 10.5. The role is marked "if applicable", so not every study has one. Where it exists, the medical monitor holds emergency unblinding authority and makes dosing decisions. This person also provides safety oversight, reviews serious adverse events (SAEs) and assesses their causality, answers protocol questions, and assists with safety reports. One duty is conditional: the medical monitor evaluates the study's stopping rules if there is no DSMB, the independent data and safety monitoring board.